Three subagents are researching in parallel in a Claude Managed Agents (beta) multiagent session, and just one of them has gone off course. Interrupting that one alone means identifying its thread on the interrupt: the client sends `user.interrupt` with the thread's `session_thread_id`. Targeting has a limit in sessions with dynamic workflows enabled. Pointing the interrupt at the primary thread does not spare open workflow runs, because those runs and their threads are treated exactly as they would be by an interrupt naming no thread.